Memory tool use is compatible with zero data retention (ZDR) on Claude Platform: the tool's ZDR status is eligible. With this tool, Claude creates, reads, updates and deletes files that persist between sessions, and the developer's application carries out each operation. A developer who requires ZDR can therefore adopt it, with one exception to check first. If the chosen Claude model is among the Covered Models, restrictions apply to that eligibility.